**Does Claude Code finish a worktree cleanup that your hook left incomplete?**

It does not. When your cleanup script returns success but leaves the worktree directory behind, git is not called, and deleting it falls to you. When the script fails with a non-zero code, Claude Code checks the directory named in the `worktree_path` input: if it exists, removal has failed and the files remain on disk, and if the script had already deleted it, the worktree is treated as removed. These rules govern the `WorktreeRemove` hook, which cleans up worktrees built by `WorktreeCreate`.